**The `clear_thinking_20251015` edit**

`clear_thinking_20251015` is a context management edit in the Claude API's beta Messages endpoint. It keeps thinking blocks for the most recent assistant turns and removes them from older turns. The optional `keep` setting is an object with `type: "thinking_turns"` and a `value` giving the number of turns, or `"all"`, which can also be written as `{"type": "all"}`.

```json
{
  "context_management": {
    "edits": [{
      "type": "clear_thinking_20251015",
      "keep": {"type": "thinking_turns", "value": 2}
    }]
  }
}
```